The clone that a `github_repository` resource places in a session's sandbox doesn't follow the repository on the Git host. In self-hosted Claude Managed Agents, the server never refreshes it, so commits made after the clone don't arrive by themselves. When the agent needs the latest code, tell it so, for example: "Fetch the newer commits before you continue the review."